From the first comparison to the last, latency candidates for a Claude API workload run at one unchanging total concurrency, agreed when the decision rules are written. Two levers are measured another way: concurrency itself and items per request. For either of these, the figure taken is how long the entire job lasts at the concurrency production uses. Both practices belong to the measured latency search, the staged weighing of many changes on an eval.